`session.status_idle` illustrates how Claude Managed Agents (beta) names persisted events: a domain (`session`), a dot, then an action (`status_idle`). `user.message` follows that same `{domain}.{action}` pattern. Event deltas, which exist only on the stream, are the exception to it. Webhook event types form a list of their own, and some are spelled differently from the stream's events. The webhook name `session.status_idled`, for example, stands where the stream uses `session.status_idle`.